**Probe and diff exit statuses**

`drop_block_probe.py` and `prefix_diff.py` are Python scripts for detecting preserved-thinking breaks on the Claude API, where an edit to earlier history invalidates thinking blocks on models such as Claude Mythos 5.2. The first replays captures, and the second compares consecutive requests.

| Script | Exit | Meaning |
|---|---|---|
| `drop_block_probe.py` | 0 | No break |
| `drop_block_probe.py` | 1 | A conversation was inconclusive |
| `drop_block_probe.py` | 2 | At least one conversation broke |
| `prefix_diff.py` | 1 | Any mismatch or chain break |

The probe's numbers do not rank severity, so CI should react to any non-zero status.